# Worked Example: Locating a Checkbox and Setting It with the Claude API's Beta Browser Toolset

Suppose a web form has a newsletter checkbox that needs to be set. Two actions of the Claude API's beta browser toolset, `find` and `form_input`, handle this in sequence.

**Step 1: locate the element.** The `find` action searches for elements that match a natural-language description, such as "search bar" or "add to cart button". Its input, `BetaBrowserFindInput`, requires a `query` string containing that description and also accepts an optional `tab_id`.

```json
{
  "query": "newsletter checkbox"
}
```

The action returns up to 20 matches, with element references. Assume the checkbox comes back with the reference `ref_7`.

**Step 2: set the value.** The `form_input` action sets the value of an input, textarea, select or checkbox. Its input, `BetaBrowserFormInputInput`, takes a `target`, a `value` and an optional `tab_id`. The target is a `BetaBrowserRefTarget`, an object with `type: "ref"` and a `ref` string that an earlier `find` or `read_page` result returned.

```json
{
  "target": { "type": "ref", "ref": "ref_7" },
  "value": true
}
```

The `value` field has the type `BetaBrowserFormInputValue`, which allows a string, a number or a boolean. A checkbox calls for a boolean, so this example sends `true`. Had the element been a select, the value would have been an option value or the option's text.

**What can break between the steps.** A reference is scoped to the tab that produced it, so `ref_7` belongs to the tab where `find` ran. It also becomes stale after navigation or a major re-render of the page.